After a refactor, the subtitle translation pipeline at a film archive fails on one step with a 400 error. The refactor added a shared helper that asks for US-only processing on every Claude call, and the failing step still uses a model older than Claude 4.6.

The helper sends `inference_geo`, the Messages API parameter that controls where model inference runs. Only Claude 4.6 and later models support it, among them `claude-opus-4-6`, `claude-sonnet-4-6`, `claude-opus-5-6` and `claude-haiku-5-5`. On an earlier model the parameter is not ignored: any request that includes it returns a 400 error.

There are two fixes. The developer can move the failing step to a supported model such as `claude-haiku-5-5` and keep `inference_geo="us"`. Alternatively, the helper can leave the parameter out for the older model, which then has no per-request control over the location of inference.